With compaction on demand, a beta feature, an integration built on Claude Fable 5.2 decides for itself when older turns get replaced with a summary. It requires the `compact-2026-09-04` beta header. The feature matters on this model because of the prefix check, which returns a 400 error when the `system` prompt, the `tools`, or an earlier message has changed ahead of a thinking block. Compaction on demand helps keep the history append-only, as that check requires. Availability by model and platform should be confirmed for each deployment.